**Q: A few members relaunched Claude Desktop and Cowork was gone, even though our Claude Desktop home choice includes it. We're on Claude for Government and didn't touch our organization's settings. What could cause that?**

Look for a conflict with a setting enforced at a higher level. Claude for Government release 2026.10.21.1 made a breaking change to how the **Claude Desktop home** setting behaves when a setting enforced above it conflicts with the choice. In that situation, members on Claude Desktop 1.52386.0 or later may lose Chat, Advanced file analysis or Cowork after a required relaunch. Compare your **Claude Desktop home** choice on the Config pages with the settings enforced at higher levels to find the mismatch.